**Subagents in a Claude Code plugin**

A subagent is a separate assistant that Claude can delegate a task to, and it has its own instructions and context window. In a Claude Code plugin, each Markdown file under `agents/` defines one. This is `agents/security-reviewer.md`:

```markdown
---
name: security-reviewer
description: Reviews code changes for security issues. Use after edits to authentication or input handling.
model: sonnet
---

You are a security reviewer. Read the changed files and report injection, authentication, and secrets-handling risks.
```

The frontmatter sets `name`, `description` and `model`, and the body below it is the subagent's system prompt.